A team running a tutoring app keeps a wiki page titled "how we set up our Claude agents." Someone clicks through settings, someone else updates the wiki a week later, and nobody can say who approved the last change. The team's databases and networks, by contrast, change only through reviewed pull requests.

The Anthropic Terraform provider brings Claude Platform resources into that same process. Terraform is a tool that describes infrastructure in configuration files, and a provider is the plugin that connects it to one service. With this provider, currently in beta, Claude Platform resources are managed as code. A change to them is reviewed, previewed with `terraform plan`, and carried out with `terraform apply`, which is the workflow the tutoring team already follows for its other infrastructure. The configuration files take over the wiki page's job of describing the setup.